**Seeing what is attached to a project and who has grants on it**

Two separate questions about a project have two separate answers in Anthropic's Compliance API. The users, groups, and organization-wide grants on a project are returned by `GET /v1/compliance/apps/projects/{project_id}/collaborators`, called List project collaborators. Which files and documents are attached is answered by `GET /v1/compliance/apps/projects/{project_id}/attachments`, called List project attachments. Both paths take the project's `project_id`.